# Annotated run: matching console lines to Claude Managed Agents events

An agent in Claude Managed Agents (beta) was asked for a Python script that saves the first 20 Fibonacci numbers to a file. Output from such a run looks similar to this:

```text
I'll create a Python script that generates the first 20 Fibonacci numbers and saves them to a file.
[Using tool: write]
[Using tool: bash]
The script ran successfully. Let me verify the output file.
[Using tool: bash]
fibonacci.txt contains the first 20 Fibonacci numbers (0 through 4181).

Agent finished.
```

The Python SDK loop that prints it reads events, the messages passed between application and agent, from a session (a running agent instance):

```python
with client.beta.sessions.events.stream(session.id) as stream:
    # the user message is sent here, once the stream is open
    for event in stream:
        match event.type:
            case "agent.message":
                for block in event.content:
                    if block.type == "text":
                        print(block.text, end="")
            case "agent.tool_use":
                print(f"\n[Using tool: {event.name}]")
            case "session.status_idle":
                print("\n\nAgent finished.")
                break
```

**Before the first line.** The stream is opened first, and the user message goes out only afterward, at the spot marked by the comment.

**The sentences.** These come from `agent.message` events. Their text is in the blocks of `event.content` whose `type` is `"text"`.

**The bracketed lines.** Each is an `agent.tool_use` event, and `event.name` supplies `write` or `bash`. The agent's prebuilt tools, which cover bash, file operations, web search and more, are enabled by the `agent_toolset_20260401` tool type. This task makes no use of the web, so web search and web fetch are disabled for it, in line with giving an agent only the tools it needs.

**The last line.** The application prints it on `session.status_idle`, the signal that the agent is done, and then leaves the loop.